A maintenance planner is impatient to get the plant's systems hooked up, so he copies the password for one of them and pastes it into the conversation. He had seen a colleague type a labor rate into the same chat and assumes this works the same way.

It does not. The `onboarding` skill in the Claude for Manufacturing plugin can take a typed commercial rate into its approval draft, but it states that "Credentials are never accepted this way." For a token, password or API key pasted into the chat, the skill tells Claude to do three things: refuse it, never repeat it, and tell the user to rotate it. The planner's next step is to rotate that password, replacing it with a new one.